Fixing a single typo in a cached system prompt, or replacing a diagram that sits before the `cache_control` marker, means the next Claude API request will not read the existing cache entry. Text and images up to and including the marked block have to be fully identical to what was cached. Hit or miss, the answer Claude generates is the same as an uncached one, since caching plays no part in producing output tokens. The rule behind the miss is called exact matching.